**Code review: a Python resume loop for code execution on the Claude API**

The submitted code handles `stop_reason: "pause_turn"`, which marks an unfinished server-side tool turn, in a manual loop:

```python
while response.stop_reason == "pause_turn":
    messages.append({"role": "assistant", "content": response.content})
    response = client.messages.create(
        model="claude-opus-5-6", max_tokens=16000, messages=messages, tools=tools
    )
```

**Keep:** the append is correct. The paused content goes back unmodified as a new assistant message, and the next request lets the server carry on from where it paused.

**Fix 1, no bound.** The `while` loop has no exit if turns keep pausing. Use a fixed count and raise an error when it is exhausted.

**Fix 2, no container.** These tools include code execution, whose sandbox is called a container. Without its ID the resumed turn starts in a fresh container and loses files written before the pause.

Revised version, for the case where `container_id` already holds the last `container.id` received:

```python
for _ in range(5):
    if response.stop_reason != "pause_turn":
        break
    messages.append({"role": "assistant", "content": response.content})
    response = client.messages.create(
        model="claude-opus-5-6", max_tokens=16000, messages=messages,
        tools=tools, container=container_id,
    )
    if response.container:
        container_id = response.container.id
if response.stop_reason == "pause_turn":
    raise RuntimeError("giving up: turn still paused after 5 resumes")
```

The `if response.container` check matters because a later response may arrive without one, and the stored ID must survive that case.

**Placement:** run this block directly after every request, before the code tests for any other `stop_reason`.

**If Skills are added later:** change the argument to the object form, `container={"id": <id>, "skills": [...]}`, so that the request names both the container and the skills.